A gateway container that restarted over and over after a clean preflight is issue 5 in the list of NVIDIA OpenShell problems kept by Anthropic's claude-quickstarts openshell-policy project (ISSUES.md). It was seen on OpenShell 0.1.2. The triggering setup was a v2 config that used the docker compute driver (`compute_driver = "docker"`), set `gateway_jwt`, enabled TLS with `OPENSHELL_TLS_CERT`/`_KEY`/`_CLIENT_CA`, and left out every `guest_tls_*` key. The check that let this config through, returning exit code 0, was `openshell-gateway --config … config preflight`.